**Which endpoint changes the default Claude Code managed settings for my organization through the API?**

Send a `POST` to `/v1/organizations/claude_code/managed_settings/rbac_group_default`. In the Claude API reference this is the Update RBAC Group Default Claude Code Managed Settings endpoint. It handles three jobs: it sets the default Claude Code managed settings, it replaces the ones already stored, and it clears them when you send `null` as the `settings` value.

The endpoint belongs to the Claude Code Managed Settings API, a beta open only to Claude Enterprise organizations. Calls need an organization-level Admin API key with the `write:claude_code_managed_settings` scope and the header `anthropic-beta: ce-claude-code-managed-settings-2026-10-06`.